Breaking the interaction into unique tasks is a planning step for a Claude support chatbot. Support chat wraps several tasks, from question answering to information retrieval to taking action on requests, into a single customer interaction. Before building, list every task Claude should be able to perform. The list ensures each task can be prompted and evaluated, and it shows the range of interactions to account for in test cases. Some teams find it helpful to draw an interaction flowchart of possible conversation inflection points.